**Retrying a failed reinstall while keeping network policies**

To preserve the sandboxes' network policies after a self-hosted Claude Managed Agents sandbox chart reinstall fails, correct whatever caused the failure and run the whole step again: delete the sandbox templates, warm pools, and Helm history Secrets, run `helm install`, and restart the deployments. This reinstall is the GKE recovery used after Agent Sandbox `v1alpha1` is removed. When the sole conflict is on `.spec.replicas`, the retry's `helm install` takes `--force-conflicts`. The command to avoid, because it removes those policies, is `helm uninstall`.